To turn on a federation rule for a particular workspace while managing an Anthropic organization as code, a Terraform configuration declares a resource that links the rule to that workspace. In the Anthropic Terraform provider (source address `anthropics/anthropic`), the resource type that does this is `anthropic_federation_rule_workspace`. The provider is public beta, pre-release software, so configurations that use it may need changes as development continues.